**Reading beta status within feature families on Claude Models on Google Cloud (Anthropic managed)**

Many Messages API features come in families, and the members of a family don't always share a status. On Claude Models on Google Cloud (Anthropic managed), the Anthropic-run Claude API reached through a Google Cloud project, a parent feature often carries no beta label while some of its extensions do.

**Thinking.** Adaptive thinking, extended thinking, interleaved thinking, preserved thinking and turning thinking off have no beta label. Progress updates and thinking titles are beta. Effort shows the same split: effort is unlabeled, and per-message effort is beta. Fast mode is unlabeled, while task budgets are beta.

**Refusals and safeguards.** Streaming refusals and classifier refusals are available without a beta label. Three features grouped under classifier refusals are beta: client-side fallback, server-side fallback and fallback credit. Enterprise Frontier Safeguards is beta throughout, including its customer traffic option and the Safety Cases API.

**Conversation and context.** Mid-conversation system messages are unlabeled, but mid-conversation tool changes and turn-scoped system messages are beta. Nearly everything else in this area is beta as well: context editing, threshold compaction, on-demand compaction with its tool runner compaction helper, message threads and Resumable Messages.

**Tool calling and output.** Here most features are unlabeled: forced tool use, parallel tool use, programmatic tool calling, message streaming with fine-grained tool streaming, and structured outputs with strict tool use and typed structured output helpers. The beta exceptions are the tool runner, the MCP connector and client-side MCP helpers.

A team that tracks its beta dependencies therefore needs to record status for each feature it uses, since the parent's status doesn't settle it.